Both `aws_region` and `aws_account_id` are mandatory in the Anthropic Terraform provider whenever the platform is AWS-based, meaning `platform = "aws"` or `platform = "bedrock"`. What counts as a correct `aws_region` differs between them. Claude Platform on AWS expects the AWS region of the workspace you're using. Claude Managed Agents on Amazon Bedrock expects one of the regions where Claude Managed Agents is available.

```hcl
provider "anthropic" {
  platform       = "aws"
  aws_region     = "us-west-2" # the workspace's region
  aws_account_id = "123456789012"
  workspace_id   = "wrkspc_01AbCdEf23GhIj"
}
```